**Workshop plan: an afternoon on Claude API latency**

*Audience.* Developers who already have a working application that calls the Claude API and whose prompts already produce good results. Latency, the time the model takes to process a prompt and generate an output, is best tackled after the prompt works well.

*Part one: study a finished example.* Everyone opens the Claude Cookbook notebook at https://platform.claude.com/cookbook/latency-optimization-latency-optimization and runs it. The notebook builds a latency eval for a sample agent, so the whole room looks at the same system. Ask participants to notice two habits as they go:

1. The notebook applies a single technique at a time.
2. It checks that output quality stays above a threshold.

*Discussion prompt.* Why not apply everything at once? Let the group reason it out: if three changes go in together and quality slips, nothing shows which one was responsible.

*Part two: list candidate techniques.* On a whiteboard, collect the standard options: choosing a faster model such as Claude Haiku 5.5, trimming prompt and output tokens, and streaming responses. Mention the caveat on `max_tokens`: when a response reaches that limit, the API cuts it off, possibly mid-sentence or mid-word, so it best suits multiple-choice or short-answer responses.

*Part three: switch to your own application.* The notebook's agent is a sample, so it cannot tell participants where their own software is slow. For that, each person runs `/claude-api latency-optimize` in Claude Code.

*Closing check.* Each participant should be able to say which resource fits which need. Someone who wants a worked example to learn from follows the Cookbook notebook. Someone who wants to improve the latency of their own application runs the Claude Code command.